The time to add context editing to a high-volume Claude agent is when individual conversations start running long enough that early tool results become irrelevant. Context editing is the Claude Platform feature that removes old `tool_result` blocks, which hold tool outputs, from conversation history. The trigger is the length of each single conversation and the fading relevance of its first results, which differs from the trigger for tool search, where the count of tools or baseline context usage is what matters.